"[Retiring] Intuit QuickBooks", the Claude connector that will stop working in January 2027, includes four listed tools whose names refer to company information, profile information and imports:

- `company-info`
- `quickbooks-profile-info-update`
- `quickbooks-transaction-import`
- `quickbooks-import-status`

Three of the four begin with `quickbooks-`, and `company-info` is the exception. Each name uses hyphens between its words.